# Runbook: request bodies on a message thread keep growing

**Scope.** Services that use the SDK thread helper for message threads (beta). A healthy thread sends small continue requests. The alert fires when every turn is a create request carrying the full conversation.

**Check 1: is a fallback model answering?** Server-side fallback works with threads on the Claude API. Look in `usage.iterations` for a `fallback_message` entry, which on a stream arrives in the final `message_delta` event. A thread keeps one model, so the API stores no turn that a fallback model wrote. The helper keeps the response and sends a create request next, with your `model` and `fallbacks` unchanged and without waiting for a 404. This goes on for as long as a fallback model answers, and continue requests return once the requested model responds. To end it sooner, move the conversation yourself, because the helper won't: start a new thread from the helper's params, set `model` to the fallback model and omit `fallbacks`.

**Check 2: did compaction run?** Compaction at a token threshold is available with threads on the Claude API, Claude Platform on AWS and Claude in Microsoft Foundry. Search for `stop_reason: "compaction"` followed by a 404. The helper then replays everything, compaction block included, or stops using `thread`. Messages precede the block in that replay, so the API might not store it. In that case the helper replays each turn or stops using `thread`.

**Check 3: is the pattern replay, `thread_not_found`, replay?** When the first continue request after a replay gets `thread_not_found` again, the API might be unable to store this conversation. A helper created with `unsupported_request_behavior` set to `continue_unthreaded` (Python spelling) stops using `thread` at that point. Without the setting it replays on every turn.